Kwame is testing a new MCP server, and his repository's `.mcp.json` already defines several others. To see how Claude Code behaves with just the new one, he has been renaming `.mcp.json` before each run and renaming it back afterward.

The `--strict-mcp-config` flag does this without touching the file. Passed to `claude agents`, which opens agent view (the screen for dispatching background sessions, in research preview), it skips the MCP servers configured in places such as `.mcp.json` and loads the ones passed with `--mcp-config`:

```bash
claude agents --strict-mcp-config --mcp-config ./test-server.json
```

`--mcp-config` takes a config file or a JSON string and is repeated once per value. Agent view passes configuration flags through to the sessions dispatched from it, so Kwame's test tasks get the same setup. On a machine governed by a `managed-mcp.json` file, he should check separately what the flag does there.